**Q: Finance asked whether the dollar figures from our agent reflect list prices or the prices we configured. How can I tell in the TypeScript Agent SDK?**

Read `modelUsage[*].costBasis`, added in Claude Agent SDK for TypeScript 0.3.246. It reports which price table each model's `costUSD` was computed from, and its type is:

```ts
'list' | 'managed' | 'unknown'
```

The field sits on each model's entry in `modelUsage`, so check it model by model rather than once for the whole session. Handle all three values in your reporting, `'unknown'` included. The same release added `modelPricing` support in the `managedSettings` option for hosts that set `CLAUDE_CODE_PROVIDER_MANAGED_BY_HOST`.